Priya runs a small training company and built a quiz app that opens inside Zoom meetings. Some attendees join as guests, and midway through a session they need fuller access before they can save their scores. She wants to ask them for it inside Zoom.

The in-client OAuth example in the zoom-apps-sdk skill of the partner-built Zoom plugin (GitHub repository anthropics/knowledge-work-plugins) covers this case with `promptAuthorize`. In-client OAuth means the user authorizes through a popup inside the Zoom client instead of a browser redirect. The example presents `promptAuthorize` as the re-authorization call for guest mode users who need to upgrade their authorization, and for any moment when a user needs to grant additional permissions:

```javascript
import zoomSdk from '@zoom/appssdk';

// Use when user needs to grant additional permissions
await zoomSdk.promptAuthorize();
```

For Priya's guests, this is the call to make when they need the upgrade.